**Q: My understanding is that only the session host can start a cloud recording with the Zoom Video SDK. Is that correct, and is there anything else I need in place?**

That is too narrow. The user needs recording privileges, and those come either from being the host or from having been granted permission. The Windows cloud recording example in the Zoom plugin (Anthropic's knowledge-work-plugins repository) lists this as one of three prerequisites:

- The session must have cloud recording enabled.
- The user must have recording privileges, as host or with granted permission.
- A valid Zoom account with cloud recording quota is needed.

Being the host therefore meets only one requirement, and the session setting and account quota still apply.